**Who does what: Messages API versus Claude Managed Agents, for tool loops and state?**

*I've built agents before and want the division of labor spelled out.*

Two responsibilities change hands between these Claude Platform options.

- **Agent loop.** With the Messages API, you write the tool loop. With Claude Managed Agents, Anthropic runs the tool loop and also handles multiagent orchestration.
- **State.** On the Messages API, managing the conversation history is your job. In Claude Managed Agents, sessions keep history and files for you.

So a Messages API agent needs your code both for looping over tool calls and for tracking what has been said. A Claude Managed Agents build leaves the loop and orchestration to Anthropic and relies on sessions for history and files.